**Add credential** gives a Claude Tag connector a second credential for the same service, so Claude holds more than one login for that tool. It is in the **⋮** menu at the top of the connector's page, which opens from the **Claude's connectors** tab in **Organization settings > Claude Tag**. The second credential is off everywhere at first. Claude can use it only after an admin chooses its Slack workspaces or channels under **Assign access**.